**Steps for setting up approval-gate hooks**

The approval-gate hooks play in Anthropic's AI-native SDLC playbook (August 21, 2026) begins with a list. Engineering leadership, working with change management and compliance, writes down the human approval gates that must survive, such as change management sign-off, release authorization and edits to protected paths. The platform engineer then expresses each gate as a hook, a script that runs before Claude acts and can allow, ask or block. The playbook adds that a block should explain itself: when a hook stops an action, Claude's output shows the reason and the route to approval.